The FDA protocol template in the clinical-trial-protocol skill (anthropics/healthcare on GitHub) offers customizable example text for Section 10.1.2, Study Discontinuation and Closure. It says a study may be temporarily suspended or prematurely terminated "if there is sufficient reasonable cause." The suspending or terminating party provides written notification documenting the reason. The recipients appear in a placeholder to be filled in: study participants, the investigator, the funding agency, the Investigational New Drug (IND) or Investigational Device Exemption (IDE) sponsor, and regulatory authorities. Participants will also be contacted, as applicable, about changes to the study visit schedule.